Some organizations manage the authentication for a claude.ai connector (an MCP server configured in claude.ai and made available in Claude Code) from within claude.ai. Claude Code connects to such a connector exactly as it would otherwise, and how it enforces the organization's tool controls stays unchanged. What does differ is the display: both the `/plugin` manager and the `/mcp` command mark the connector with the word `managed`.